A freelance consultant works in a dozen client codebases and exports his Claude Code usage to a dashboard. He would like to see activity per codebase, and so far he has been matching timestamps against a notebook where he jots down which project he had open.

Claude Code can label the data for him. Setting the environment variable `OTEL_METRICS_INCLUDE_REPOSITORY` to `true` tags OpenTelemetry metrics and events with `vcs.*` attributes, a group of labels that identify the repository the session belongs to. Those attributes are excluded by default, which explains their absence from his charts. The variable requires Claude Code v2.1.269 or later, so an older installation has to be updated first. On his Windows laptop, in PowerShell:

```powershell
$env:OTEL_METRICS_INCLUDE_REPOSITORY = "true"
claude
```

A value set this way lasts for that terminal session only.